A developer maintains the bootstrap server that delivers configuration to his company's third-party (3P) Claude Desktop deployment, using the nested v2 response. He is reviewing whether an app update requires him to change where the deployment name and subtitle sit in that response.

It does. Claude Desktop v1.25927.0, released on 2026-08-04, made a breaking change to the nested v2 bootstrap response by moving four keys:

| Key | New parent |
|---|---|
| `deploymentDisplayName` | `appearance` |
| `deploymentDisplaySubtitle` | `appearance` |
| `endUserAttribution` | `workspace` |
| `userContentRendererUrl` | `workspace` |

He updates his server to emit the two display keys under `appearance` and the other two under `workspace`. His colleague who writes device-management profiles has nothing to rename, because the flat MDM key names were unchanged.